Removing the password from `encrypted.pdf` at the command line is done by supplying that password and writing the result to `decrypted.pdf`. Turning page 1 of a document by 90 degrees is another one-line job, expressed as `--rotate=+90:1`. The `pdf` skill in the research-agent demo of anthropics/claude-agent-sdk-demos assigns both commands to the command-line tool qpdf.

```bash
qpdf --password=mypassword --decrypt encrypted.pdf decrypted.pdf
qpdf input.pdf output.pdf --rotate=+90:1  # Rotate page 1 by 90 degrees
```